**Q: I assumed the metrics-review skill in Anthropic's Product Management plugin was only for scheduled quarterly reviews. Is that right?**

No, it covers more than that. The description of the metrics-review skill, which lives in the anthropics/knowledge-work-plugins repository, names four situations for using it. The first is a recurring metrics review, which can be weekly or monthly as well as quarterly. The second is investigating a sudden spike or drop, which has nothing to do with a calendar. It is also intended for comparing performance against targets, and for turning raw numbers into a scorecard with recommended actions. If a number fell sharply this week and you want to know why, that is one of the skill's stated uses.